`BetaManagedAgentsSessionMultiagentCoordinator` is the resolved coordinator topology on a session in the Claude Managed Agents beta Sessions API. Its `type` is `"coordinator"`. Its `agents` array holds the full `agent` definitions that the coordinator may spawn as session threads, and each element is either a `BetaManagedAgentsSessionThreadAgent` or a `BetaManagedAgentsAdvisor`.

```
type: "coordinator"
agents: array of BetaManagedAgentsSessionThreadAgent or BetaManagedAgentsAdvisor
```